Before touching the live API, a developer of a choir-management app wants a realistic fixture for the parser that reads the reply after she sets up a weekly agent job.

In Claude Managed Agents (beta), creating a scheduled deployment returns a deployment object. For the expression `0 20 * * 5` in `America/New_York`, an example looks like this:

```json
{
  "id": "depl_01xyz",
  "status": "active",
  "paused_reason": null,
  "schedule": {
    "type": "cron",
    "expression": "0 20 * * 5",
    "timezone": "America/New_York",
    "last_run_at": null,
    "upcoming_runs_at": [
      "2026-05-09T00:00:00Z",
      "2026-05-16T00:00:00Z",
      "2026-05-23T00:00:00Z"
    ]
  }
}
```

Her parser has to accept `null` in both `paused_reason` and `last_run_at`. The `id` and `status` fields sit at the top level, while `last_run_at` and `upcoming_runs_at` are nested in `schedule`. The three fire times are one week apart and written in UTC. They show the exact schedule; actual execution adds jitter of at most 9 minutes.